Anthropic's Claude Agent SDK, used for building Claude agents, emits OpenTelemetry traces and audit events into Google Cloud Observability, according to the webinar "Claude on Google Cloud: Monitoring and Securing Agents at Scale". Anthropic and Google Cloud list how this works among the session's lessons. Tracing and auditing what an agent actually did is one of the two questions the session sets out to answer for security and IT teams.